A planning manager at a hotel chain is asked what next year would look like if occupancy fell. She wants to try several assumptions, but the approved plan in Cube is the one everyone reports against, and she must not alter it.

The Cube MCP server, which connects Claude to Cube through the Cube Software listing in the Claude marketplace, supports scenario modeling for this case. A user can duplicate a scenario and test assumptions without touching the plan of record, meaning the official version of the plan. The server's tools include `duplicate_scenario`.

Her steps follow that order. She asks Claude to duplicate the scenario, and she then tests the lower occupancy assumptions on the copy. Because the experiments happen in the duplicate, the plan of record stays as it was approved.